Showing a reply on screen piece by piece, rather than waiting for all of it, takes one context manager and one loop in async Python. With the Anthropic Python SDK's async client (`AsyncAnthropic`), pass `max_tokens`, `messages` and `model` to the `client.messages.stream(...)` helper inside an `async with` statement. The attribute to loop over for the incoming text is `text_stream`. In this example, `client` is an `AsyncAnthropic` instance and the model is `claude-opus-5-6`.

```python
async def main() -> None:
    async with client.messages.stream(
        max_tokens=1024,
        messages=[{"role": "user", "content": "Say hello there!"}],
        model="claude-opus-5-6",
    ) as stream:
        async for text in stream.text_stream:
            print(text, end="", flush=True)
        print()
```